**Claude Tag's sender check when no other Claude organization is in the Grid**

Claude Tag checks which workspaces a sender belongs to before acting on a request in a Slack Enterprise Grid channel shared with an unpaired workspace, one not paired to any Claude organization. If no other Claude organization is paired in the Grid, it acts for members of your paired workspaces. It also acts for people who belong to unpaired workspaces alone, as long as the app has been added to their workspace and Slack reports a home workspace for them. The home workspace is the one Slack lists on the person's account.